Taking over a tour-guide script generator from a departed colleague, a developer finds that it is managed in the Claude Console and that its servers are hosted on AWS. From those two clues the developer concludes that it must be on Claude Platform on AWS. The invoices, however, come from Anthropic.

Anthropic billing points to a direct Anthropic account, which is a distinct product. Direct accounts cover the first-party Claude API and claude.ai plans, are billed by Anthropic, and are managed in the Claude Console and at claude.ai.

The console alone can't settle the question, because both products use the Claude Console. Billing separates them: Claude Platform on AWS is the Claude API platform billed through AWS Marketplace, and it is managed in the Claude Console and the AWS Console. The handover notes should list this generator under the first-party Claude API.